**Q: I assumed that when Claude opens a spreadsheet through the Box connector, it only handles plain text and the formulas get lost. Is that right?**

No, that assumption is mistaken. According to the Box connector's listing in the Claude marketplace, Claude can work with supported Excel files while preserving details such as formulas. The same applies to supported Word, PowerPoint and PDF files, and the listing also names charts and page layout among the details that are kept. Note the word "supported": the claim is made for supported files in those four formats.